**One trace from your Java code down to the Claude API**

Following an operation such as "summarize issues" from application code to the Claude API requires the spans to nest in one OpenTelemetry trace. What achieves this with the Anthropic Java SDK is where the call is made: inside one of your own spans, while that span is current. From the outside in, the trace then reads as your span, the SDK span within it, and the API span within the SDK span.